**Listing and reading Claude Tag sessions from Slack**

An organization on an Enterprise plan that wants a list of the Claude Tag sessions begun in Slack, along with their transcripts, got a way to retrieve both on November 12, 2026. The capability was announced as a beta in the release notes for Claude Code 2.1.323. Those sessions were made available through the Compliance API.